Turn two of a veterinary clinic's appointment bot fails with a 400 error. The developer had asked the Claude API to remember the conversation on turn one, but a shared request builder still attaches the system prompt everywhere.

In message threads (Messages API beta), a continue request omits `system` and `tools`, because the thread keeps the values from the create request. Sending either, even as `null`, returns a 400 error. The request holds only the messages since the previous response and that response's `id`. Here in Python, `first` is the create response:

```python
second = client.beta.messages.create(
    model="claude-opus-5-6",
    max_tokens=1024,
    messages=[{"role": "user", "content": "Is Thursday morning free?"}],
    thread={"type": "continue", "previous_message_id": first.id},
    betas=["message-threads-2026-08-12"],
)
```

The `id` moves forward with the conversation. Turn three points at `second.id`, and each later turn uses the newest response `id`.